**Opting out of server-side auto mode classification**

Teams running Claude Code on Bedrock, Vertex, Foundry or a gateway got a way to decline the new auto mode default that arrived on September 19, 2026. Version 2.1.278 moved auto mode to a classifier on the server, one with no charge for classifier overhead. For those four kinds of deployment, the release named a single switch for leaving that default, an environment variable given the value zero:

```bash
CLAUDE_CODE_AUTO_MODE_SERVER=0
```